A bakery owner opening an online shop has never bought ads. Should she start with search ads, social ads, or ads aimed at people who already visited her site? And what should she try first?

These are the questions that `ppc-channel-strategy` is meant for. The skill ships in PPC & Paid Media Skills - Automations.app, a plugin from Automations.app listed in the Claude marketplace. It plans PPC and paid media across paid search, paid social and retargeting, the three options she is weighing. Its description names the moments to use it: when selecting channels, when selecting funnel roles, or when selecting first tests. A funnel role is the job a channel does on the way from first contact to purchase. Since she faces all three choices, she can add the plugin to Claude and plan with this skill.